**Asking Claude Code for ads without typing QuickDesign commands**

"analyze Kizik's recent ads" and "generate a UGC ad for this product page" are the QuickDesign CLI README's examples of requests that a person can type into Claude Code instead of running commands by hand. The `quickdesign …` calls are made for the user. This routing depends on one condition: the Claude Code skill that ships with the QuickDesign CLI must already be installed.